Three chores come with calling Claude Platform on AWS: signing requests with AWS SigV4, deriving the base URL from the AWS region, and adding the `anthropic-workspace-id` header. The Anthropic SDKs provide a platform-specific client, currently in beta, that takes care of them. Go developers use `anthropicaws.NewClient()`, Java `AwsBackend`, Rust `aws::Client`, Ruby `Anthropic::AWSClient`, PHP `Anthropic\Aws\Client` and C# `AnthropicAwsClient`. Capitalization differs between TypeScript's `AnthropicAws` and Python's `AnthropicAWS`.